One stubborn item sits in the retry queue of an aquarium-care assistant on Claude Platform on AWS. It is an early conversation, and each attempt to fetch it ends in "service unavailable."

The date of the message is worth checking. On Claude Platform on AWS, a message sent before the workspace started using its safety data bucket can keep returning 503 on a message read, the Safety Cases API request that reads a flagged message. If the workspace has a customer-managed key, that key should be checked as well.

When the message still can't be read, the developer investigates it another way. In a workspace with a Case bucket, she looks for the message's Transcript there, at the location that the Safety Case file gives in `transcripts[].object_key`. Without a Transcript, she uses her own logs. The response to the Safety Case remains due within its 7 days.